Three jobs stay with your own TypeScript event loop even when the SDK executes custom tools for a Claude Managed Agents session: sending the `user.message`, displaying the agent's messages, and confirming paused calls. The confirmation branch, which handles `evaluated_permission === "ask"`, must be extended to cover `agent.custom_tool_use` events. The loop should not run the tool itself. That part belongs to the session tool runner, `client.beta.sessions.events.toolRunner`, which works alongside the loop because it sends no confirmations and surfaces no messages.